**`num_turns: 0` on queued subagent reports**

`num_turns: 0` together with an empty `result` is how most queued subagent reports end in auto mode, following a change in version 0.3.321 of the Claude Agent SDK for TypeScript. That release made the queued reports share one model call. Every report still has its own message and its own result. All of them except the last one end with the empty `result` and `num_turns: 0`.